Claude Models on Google Cloud (Google managed) requires linked Google Cloud projects from a company whose customers (end customers) apply to Anthropic for zero data retention (ZDR). The company can't unlink these projects itself. It must also keep ZDR off whichever project serves end customers that Anthropic hasn't approved. Since ZDR can apply to a project as a whole, the company asks its account team how approved end customers' traffic should be sent.